**Advisor tool: required while a call is open**

The advisor tool of the Claude API (beta `advisor-tool-2026-03-01`) lets the request's model consult a second Claude model, and its definition has to stay in `tools` for as long as an advisor call is pending. A call counts as pending in two situations: after `pause_turn`, or when there is `tool_use` in the same turn. A request sent without the tool at such a point returns a 400.